**Will a 700,000-word corpus fit in 1M tokens?**

The answer depends on the Claude model. At about 750k words per 1M tokens, the ratio for models before Claude Opus 4.7, such a corpus would come in under a million tokens. On Claude Haiku 5.5 it would not, because a million tokens there holds roughly 555k words, or 2.5M Unicode characters. The lower ratio is a property of the current Claude tokenizer, which was introduced with Claude Opus 4.7.